A restaurant chain pushes menu updates to dozens of kiosks through a Python agent. The developer tidied up only on a normal exit, so a failed request left one sync still running and a finished sync missing from the saved history.

Each sync is an async tool call on the Claude Messages API, open from its `"running"` result until a final one. Anthropic's example Python loop puts the cleanup in a `finally` block, which runs however the loop stops, including after a failed request or an error during a wait. The block does three things:

1. It adds to `messages` the final results that the loop didn't send.
2. It stops the work of each running call.
3. It ends each of those calls with a `failed` result in `messages`.

No request is needed for this. The stored results take effect the next time the conversation is sent.